**Q: I like the idea of counting tokens before every Claude request, but I'm nervous. Won't that double my API calls, add to my bill, and push me into rate limits twice as fast?**

It won't add to your bill or eat into your message quota. Token counting in the Claude API is free. It also has a rate limit separate from the one for sending messages, so calling `client.messages.count_tokens()` before each request doesn't use up your limit for sending messages. Separate doesn't mean unlimited: counting has a rate limit of its own. An app that summarizes uploaded PDFs can call `count_tokens()` on each request, check the number of input tokens against a limit it sets, and call `client.messages.create()` only when the request is under that limit.